`CMA_STORE__CREDENTIALS_ENCRYPTION_KEY` and `CMA_STORE__CREDENTIALS_ENCRYPTION_KEYS_RETIRING` are the two variables that resolve the log message `sealed under a different encryption key` in self-hosted Claude Managed Agents. The first always takes your newest encryption key. The value of the second depends on the operation. When you redeploy the old release, copy the new release's value if it has one. When you restore a backup, enter the encryption key that the server had at the time of that backup.